# A prefix-by-prefix tour of an EFS customer-owned bucket

Browsing the Amazon S3 bucket that the setup file creates for Enterprise Frontier Safeguards (EFS, in beta) customer-owned storage, you meet several prefixes, each governed by different rules.

**`slab/`.** The bucket policy denies permanent deletes of object versions here. A lifecycle rule deletes old versions after 3 days, and S3 Inventory reports on the prefix daily.

**`media/`.** Old versions also go after 3 days, and a daily inventory report covers it.

**`inventory/`.** Amazon S3 drops the `slab/` and `media/` reports here, inside the same bucket, which the bucket policy permits. Inventory reports expire after 14 days.

**`safeguards-data/inventory/`.** Two more reports arrive here, covering the same `slab/` and `media/` prefixes under `safeguards-data/`.

Some lifecycle rules depend on the kind of file. Transcripts and Safety Case summaries expire at 28 days, and their earlier versions are deleted 3 days after that. Remaining Safety Case files, including your team's responses, last 2,555 days (about 7 years), and an earlier version of one is kept for that same span once it stops being current. Incomplete multipart uploads are stopped after 7 days, and leftover delete markers are cleared.

The bucket policy has two more effects. Requests without TLS are refused. So is any IAM role whose name begins with `anthropic-efs-`, apart from this setup's own roles. Leave that string out of the names and paths of your roles, including whichever role deploys the setup file.